**Granting or rejecting a spend limit increase request in Python**

Rejecting a spend limit increase request and granting one produce different return types in the Anthropic Python SDK. A rejection is a POST to /v1/organizations/spend_limit_increase_requests/{spend_limit_increase_request_id}/deny and gives back a `BetaSpendLimitIncreaseRequest`. A grant is a POST to the matching path ending in /approve and gives back an `IncreaseRequestApproveResponse`. The beta methods are `deny` and `approve` on `client.beta.organization.spend_limits.increase_requests`, each called with the request's ID and keyword parameters.

```python
increase_requests = client.beta.organization.spend_limits.increase_requests
increase_requests.deny(spend_limit_increase_request_id, **params)
# BetaSpendLimitIncreaseRequest
increase_requests.approve(spend_limit_increase_request_id, **params)
# IncreaseRequestApproveResponse
```